**Q: We're picking an MCP client for a nightly job that has no human logging in. Can I assume any client handles OAuth client credentials?**

No. Support for the OAuth Client Credentials extension of the Model Context Protocol (MCP), identified as `io.modelcontextprotocol/oauth-client-credentials`, varies by client. The extension lets an automated system authenticate with a client ID and secret, or with a signed JWT assertion, so no browser redirect or user approval is needed. One client may implement it while another does not, so look up your candidate in the MCP client matrix before you design the job around it. If you write the client yourself, the official TypeScript SDK (`@modelcontextprotocol/client`) and Python SDK (`mcp`) both have built-in client credentials support and handle token acquisition and refresh automatically.